"Turn off thinking" has stable status on Claude Platform and lets Claude answer without reasoning first. Ten model IDs support it:

- Opus: `claude-opus-5`, `claude-opus-4-8`, `claude-opus-4-7`, `claude-opus-4-6`, `claude-opus-4-5-20251101`
- Sonnet: `claude-sonnet-5-5`, `claude-sonnet-5`, `claude-sonnet-4-6`
- Haiku: `claude-haiku-5-5`, `claude-haiku-4-5-20251001`

Claude Opus 5 and Claude Haiku 5.5 use `disabled` for it and Claude Sonnet 5.5 uses `between_tools`, each at `high` effort or lower.